**Q: My AI research answers come back so generic. I type something like "labor regulations" and get a wall of nothing. What should I be putting in?**

Add context. Claude Academy's AI Fluency for Small Businesses course uses the term Description for communicating what you want to a model, and it says effective Description for research explains three things:

- what your business does
- what you are trying to accomplish
- what you specifically need to know

A two-word query like "labor regulations" supplies none of these. A stronger version would say that you run a landscaping company, that you are planning to take on more staff, and that you need to know which compliance steps and costs to expect.